**Five questions teams ask before pointing Claude Managed Agents at GitHub**

*What can the agent do with a repository?*
It can work with the code and it can open pull requests, and each of those has its own setup. Adding a `github_repository` resource to a session places a clone in the session's sandbox, where the agent reads the code. Connecting the agent to the GitHub MCP server lets it make pull requests.

*Is this generally available?*
No. Claude Managed Agents, GitHub access included, is in beta under the header `managed-agents-2026-04-01`. The beta is offered on the Claude API, Claude Platform on AWS, and Claude Models on Google Cloud (Anthropic managed).

*What happens to session data?*
A session is a stateful resource, and its transcript stays until you delete it. Managed Agents is not eligible for zero data retention (ZDR), with one exception: self-hosted Managed Agents under Legacy ZDR.

*Will every session on the same repository be equally slow to start?*
Mounted repositories are cached, so later sessions that use the same repository start faster.

*Can we skip the GitHub token?*
Only for some work on public code. When the resource has no `authorization_token`, a public repository still clones and the agent can commit locally, but `git push` fails. A private repository with no token fails to clone, and that failure comes after the session has been created. When you do supply a token, cloning private repositories and creating pull requests each need the `repo` scope. Reading or creating issues needs `repo` for private repositories or `public_repo`. Choose a fine-grained personal access token limited to the permissions the job needs, and avoid tokens with broad access to your GitHub account.